Growers in a farming cooperative send in their harvest logs as Excel workbooks, and the co-op's developer wants Claude to tidy them into one consistent layout. The current workaround reads every cell and pastes the values into the prompt as text, so Claude never works on the workbook itself.

Claude Platform has a route for supplying real files. Agent Skills, such as Anthropic's `xlsx` Skill, run in the code execution environment of the Messages API, and they can be given input files to work on. Two steps are involved. First, the developer uploads each harvest log with the Files API. Second, the Messages API request references the uploaded file with a container upload block.

That request still needs the usual Skill setup: the Skill listed in the `container` parameter and the code execution tool in `tools`. Any workbook the Skill produces returns as a `file_id` to download through the Files API.